**When to choose OAuth Client Credentials**

OAuth Client Credentials is the recommended Model Context Protocol (MCP) authorization extension in three scenarios:

- a background service or daemon accessing an MCP server
- a CI/CD pipeline calling MCP tools
- a server-to-server API integration

The extension uses the OAuth 2.0 client credentials flow, which needs no user interaction. It is not active by default and requires an MCP client that explicitly supports it.